**Enable Claude Tag in this workspace / in this channel**

**Enable Claude Tag in this workspace** and **Enable Claude Tag in this channel** are the enable switches for a single Slack workspace or channel in Claude Tag admin settings. Each appears at the top of the **General** tab on that workspace's or channel's page. With the switch off, Claude doesn't respond to @-mentions there. Members who have connected a Claude account can still send Claude one-to-one direct messages. On the Team plan, a single switch on the **Slack** page normally replaces these.